**Three solvers and a judge for each homework problem?**

A design in which several agents solve the same algebra problem and another agent picks the winner repeats one task rather than dividing it. Claude Managed Agents (beta) advises against it for agents that handle a single question at a time; tutoring solvers, support agents and document Q&A agents produce their own answers. The exception is a checker the user explicitly requests, built with its added per-answer cost stated. Subagent rosters and workflow runs, the two delegation mechanisms, are reserved for independent pieces of work.